**Sessions** is a sidebar item in the console on a self-hosted Claude Managed Agents server. Select it, then select a session, to open any session other than the one you just started. This includes sessions that an application started through the API. Your role determines which sessions the console shows you.